**Google Workspace connectors and live editing**

The Google Workspace connectors let you edit Google Docs, Google Sheets and Google Slides live with Claude. Connectors are the integrations that link the Claude apps to outside services, and this live editing spans three file types: documents, spreadsheets and presentations. The support article "Use Google Workspace connectors" describes the capability at https://support.claude.com/en/articles/10166901-use-google-workspace-connectors.